Newly made an administrator of her nonprofit's Anthropic organization, an office systems manager wants to tidy up its access roles and asks which ones she is allowed to edit or remove. The documentation of the `anthropic_beta_rbac_roles` data source, part of the Anthropic Terraform provider (public beta), draws the line by the kind of role. A `built_in` RBAC Role is provisioned by Anthropic, and the organization's administrators cannot change or delete it. A `custom` RBAC Role is one that the organization's administrators can change and delete.

To tell them apart, she reads the `source` attribute of each entry in the data source's `items` list, which holds the nested attributes `built_in` and `custom`. Her cleanup list should contain only roles marked `custom`. More values of `type` may be added, so a role that is not `built_in` is not necessarily `custom`.